# Troubleshooting: marketplace archive validation fails

This entry covers `POST /v1/organizations/plugin_marketplaces/validate_archive`, the Plugins API endpoint for Claude Enterprise organizations that tests whether a zipped plugin marketplace would synchronize into claude.ai.

**The request returns 400.** Inspect the form-data body. It must contain one file part called `archive`, sent with a filename. A missing filename, a duplicate archive part or an extra form field each causes a 400.

**The request returns 413.** The `.zip` exceeds the 32 MB maximum.

**A report arrives, but nothing was validated.** An archive that cannot be read as a marketplace is not refused; it is reported with `valid: false`. Look at `manifest_error`, which is set when the archive could not be read or when `marketplace.json` is missing, malformed or over a limit. Its companion `manifest_error_code` is a stable identifier, and it is null whenever `manifest_error` is null.

Send the same request again later for these codes:

- `marketplace_host_rate_limited`
- `marketplace_host_server_error`
- `marketplace_host_timeout`
- `marketplace_host_unreachable`
- `marketplace_repo_access_denied`
- `marketplace_validate_deadline_exceeded`
- `marketplace_validate_network_error`

A code outside this list usually points to something you need to fix, and the text of `manifest_error` describes it. If the archive itself seems to be the problem, confirm that it uses DEFLATE or STORE compression and that the marketplace contents sit at the root or inside one wrapping folder. More codes may be added, so an unfamiliar value is possible.

**The deadline error keeps returning.** Retrying does not always clear `marketplace_validate_deadline_exceeded`. It can recur when the plugin sources outside the marketplace are too many or too large.